**We've always frozen our test suites after sign-off so scores stay comparable. Should the eval for our Claude API app be frozen too, given that the audit came back clean?**

An eval is best treated as a living suite, whatever the audit found, and a clean result doesn't change that. Three kinds of upkeep continue after sign-off:

- New failure modes seen in production become cases.
- Saturated items, the cases that no longer separate the systems being compared, are hardened.
- The judge, the grader that scores outputs, is re-calibrated when it drifts.

If users of your app hit a kind of failure next month that no case covers, that failure belongs in the suite as a new case.